**Q: New to Claude Code. Can someone paste the exact config to make my Mac play a chime when Claude wants me?**

Put this in `~/.claude/settings.json`:

```json
{
  "hooks": {
    "Notification": [
      {
        "hooks": [{ "type": "command", "command": "afplay /System/Library/Sounds/Glass.aiff" }]
      }
    ]
  }
}
```

This defines a Notification hook, a command that Claude Code runs when Claude needs your attention. Here the command is `afplay /System/Library/Sounds/Glass.aiff`, which plays the Glass system sound. That command is for macOS, although Notification hooks themselves work in any terminal. Note the nesting: `hooks` appears at the top level and again inside the `Notification` entry. Any built-in desktop notification or bell continues to fire next to the chime.